**I assumed sending `null` and leaving a field out were the same thing to the Claude API. My Rust reviewer says no. Who's right?**

Your reviewer. A `null` often clears a value that was stored earlier, while an omitted field is simply absent from the request. Anthropic's beta Rust SDK has you choose between the two when you pass an `Option` to the setter of a nullable field. Bring the trait into scope first:

```rust
use anthropic::OptionExt;
```

Then call one of its methods on the `Option` as you hand it to the setter. With `.or_unset()`, a `None` drops the field from the request. With `.or_null()`, a `None` goes out as `null`. If `None` in your code means "I have nothing to say about this field", `.or_unset()` is the match.